# Design Note: Carrying Claude's Reasoning Across Turns on Amazon Bedrock

## Context

The application uses extended thinking, which gives Claude time to reason through complex problems before responding. The reasoning exposes how Claude breaks a problem down and arrives at its answer, so the team wants it available for debugging and wants to include it in follow-up requests. Reasoning can arrive in two forms, and the message history has to handle both.

## Form 1: readable, signed reasoning

The `reasoningText` object has a `text` field with the thinking and, next to it, a `signature` field with a cryptographic signature. When previous reasoning is sent back, the signature confirms that nobody has altered it. This prevents safety issues that modified reasoning could cause.

**Decision:** Store the reasoning exactly as received, with its signature. Debug views may display `text`, but no code rewrites the copy that returns to Claude.

## Form 2: redacted reasoning

If safety systems flag the thinking, `reasoningContent` holds `redactedContent`, an encrypted byte string, instead of readable text. Developers cannot read it, yet Claude can receive it again without loss of context.

**Decision:** Treat `redactedContent` as valid history and pass it back. Debug views show a label stating that the reasoning was redacted.

## Testing

Both forms get test coverage. A special test string forces Claude to return redacted content, so the second path can be triggered on purpose to confirm that the code copes with it.